A freelance developer has booked an afternoon to connect a client's issue tracker to an AI agent. She wants to know what to install and which permissions to request ahead of time, so that she isn't left waiting halfway through.

The Linear × Claude Managed Agents quickstart in the anthropics/claude-quickstarts repository lists its needs. Her machine needs Bun and the `ant` CLI, version 2.0 or later:

```bash
brew install anthropics/tap/ant
```

She also needs a public HTTPS tunnel such as ngrok, and admin rights on a Linear workspace, which is the item to ask the client for. Anthropic auth can come from either of two places: running `ant auth login` once, or an API key from platform.claude.com. The project also requires `@anthropic-ai/sdk` ≥ 1.0.0.